The Verification Portal is where organizations request Anthropic's programs, and it is where a cloud account gets linked on Claude Platform. You enter the account's ID in the portal, an admin of that account runs a short setup in your cloud, and the portal checks the result. A successful setup ends with the account showing as Linked. The link shows Anthropic that the account is yours, because only someone who administers the account can run the setup.